Accountability for a parallel Claude Code session rests on logging: its actions are recorded and attributed to the engineer who ran it. Control rests on the repository, because hooks and permission settings configured there cover every session. The reason for placing controls in repo configuration is volume, since output grows as sessions are added. This is how Anthropic's AI-native SDLC playbook, by Louis Claxton, sets out the governance considerations for parallel sessions and subagents.